**Q: For a medical device, what does the clinical-trial-protocol skill treat as mattering most during research?**

Predicates and classification. The notes for Claude in the research step of Anthropic's clinical-trial-protocol skill (healthcare plugin, anthropics/healthcare repository) say of devices: "Predicate devices are critical; classification determines pathway and requirements". Classification means Class I, II or III, and the pathway is 510(k), De Novo, PMA or Exempt. The skill directs Claude to the FDA Product Classification Database to determine a device's class and code, and to the FDA 510(k) Database to search for predicate devices.